This morning a warehouse scheduling agent started assigning trucks to a closed loading dock. The developer suspects that something recently changed in the notes the agent carries between sessions, and wants to see the latest changes before older ones.

In Claude Managed Agents (beta), those notes sit in a memory store, and each change to them is saved as an immutable snapshot called a memory version. The ListMemoryVersions operation lists a store's versions:

```
GET /v1/memory_stores/{memory_store_id}/memory_versions
anthropic-beta: agent-memory-2026-07-22
```

Results arrive newest-first, so the most recent change is at the top and no client-side sorting is required. The developer reads downward until reaching the edit about the dock. Like every endpoint, the request also needs an `anthropic-version` header and an API key.